A default value on a self-hosted Claude Managed Agents server applies only until something overrides it. The YAML settings file overrides the default, and an environment variable, which most settings have, overrides the file. Both forms derive from the setting's dotted key. In the file, each dot is one step of nesting. For the variable, capitalize the key, swap every dot for two underscores, and put `CMA_` in front. The listen address, whose key is `server.addr`, therefore has the variable `CMA_SERVER__ADDR`.